**My Cardboard project lives in the chat where I made it, so I have to finish there, right?**

No, it isn't tied to that conversation. Cardboard, the AI video editor plugin in the Claude marketplace, saves projects to your Cardboard account, which means you can pick them up in any chat. You might begin an edit in one conversation, then open a new chat later and continue working on the same project. When you're done, you can export the video as a 4K MP4.